Wanting to adjust one detail of how Anthropic obtains his identity provider's signing keys, Kenji, an infrastructure engineer at a robotics firm, drafts a request containing only that detail. He expects it to be merged with the existing key settings.

It will not be merged. The Claude API's beta Update Federation Issuer endpoint, `POST /v1/organizations/federation_issuers/{federation_issuer_id}`, is a partial update of a federation issuer, the organization's record of a trusted external OIDC provider. The `jwks` body parameter, which holds the signing key configuration, behaves differently inside: setting it replaces the entire JWKS configuration at once. Its value takes one of three shapes: `BetaJWKSDiscovery`, `BetaJWKSExplicitURL` or `BetaJWKSInline`.

Kenji therefore builds the complete configuration he wants, including the parts he is keeping, and sends it whole. For updates that do not concern keys, he leaves the optional `jwks` out. The call needs an `org:admin` OAuth access token; Admin API keys are refused.